Parents link a lesson calendar partway through chatting with a music school's assistant. In the first draft, the developer tried to pack the calendar server's address and access token into the message that switches its tools on.

The Claude API splits that configuration in two when an MCP connector server is added mid-conversation (beta, with `inline-tools-2026-09-15` plus one `mcp-client` header). Connection details stay in the request's `mcp_servers` list:

```json
{"type": "url", "url": "https://mcp.example.com/calendar", "name": "calendar", "authorization_token": "YOUR_TOKEN"}
```

The appended system message holds a `tool_addition` block that only points to the server through `mcp_server_name`:

```json
{"type": "tool_addition", "tool": {"type": "tool_definition", "definition": {"type": "mcp_toolset", "mcp_server_name": "calendar"}}}
```

A URL or token never goes in a `tool_addition` block. Requests that use the MCP connector keep its data retention terms, including when the server arrives mid-conversation.